A supervising partner signs off on everything that leaves his team. His worry about drafting with an AI model is specific: a clause that nobody at the firm wrote, or a citation that doesn't exist, might appear in a client document.

Smarter Drafter's listing in the Claude marketplace addresses this concern for the Smarter Drafter MCP, which connects Claude to a firm's document automation engine. The listing says, "Every word in the output comes from your firm's approved precedents," and it adds, "No hallucinated clauses, no fabricated citations." Precedents here are the firm's approved template documents. The claim rests on how the work is divided. Claude gathers the information and selects the template, but Smarter Drafter always generates the document deterministically, just as it would if someone completed the form manually.